One string links the two MCP-related parts of a `POST /v1/agents` body in Claude Managed Agents (beta, `anthropic-beta: managed-agents-2026-04-01`). If the server in `mcp_servers` is named `my-tools`, that same value reappears under `tools` as `mcp_server_name`. The object holding it may sit beside an `agent_toolset_20260401` entry in that array, and its `type` is `mcp_toolset`.

```json
"mcp_servers": [
  { "type": "url", "name": "my-tools", "url": "https://my-mcp-server.example.com/sse" }
],
"tools": [
  { "type": "mcp_toolset", "mcp_server_name": "my-tools" }
]
```